**From GP packages to LP reporting**

Fund valuation work can run from the packages a general partner (GP, the fund's manager) supplies, through a valuation template, to reporting prepared for the limited partners (LPs, the fund's investors). The Claude marketplace on claude.com lists a plugin for that sequence: one that ingests the GP packages, runs the valuation template and stages the LP reporting. That plugin is called Valuation Reviewer.